**Requests rejected in a workspace when the end-customer ID is left out**

Ordinarily, a Claude API request with no end-customer ID goes through and simply isn't attributed to anyone. In some workspaces, omitting the ID or sending a different customer's gets the request refused. That happens when the workspace has a user profile attached, in which case only that profile's `uprof_` ID is accepted on inference calls. The attachment comes from the `user_profile_id` value set when calling Create Workspace or Update Workspace.